**A 400 error after pruning the tool list**

An agent on the Claude Messages API withdraws several tools partway through a conversation, and the next request fails with a 400 error. If `messages` holds a result marked `status: "running"`, or a late result sent afterward for such a call, check what is still available after the final message. Async tools require one particular tool to be there. Introducing that tool in `tools` has its own cost, because any change to `tools` invalidates the prompt cache. The tool in both cases is the wait tool.